An editor has spent an hour refining a manuscript outline with Claude inside a writing tool that Hana built. The final reply fails, Hana's code catches an exception, and her fallback opens a blank chat, so the editor has to explain the whole book again.

Hana's tool uses streaming input in the TypeScript Agent SDK, with an async generator as the `prompt` of `query()`. If the last response ends in an error result, the `for await` loop over `query()` yields the result and then throws, which is the exception that her `try`/`catch` handles.

The conversation can continue after that throw. She starts a new `query()` call that resumes the session, and the editor's next message goes there. This step matters only for the last response: while the generator has more messages to send, an earlier response's error result doesn't throw.